**What `CLAUDE_CODE_DISABLE_EXPERIMENTAL_BETAS=1` removes**

`CLAUDE_CODE_DISABLE_EXPERIMENTAL_BETAS=1` removes pre-release capabilities and their `anthropic-beta` values from Claude Code's requests, including:

* Context management and the `context_management` body field
* Beta tool schema fields such as `strict` and `defer_loading`
* The structured-output field `output_config.format`, on v2.1.287 or later
* `output_config.task_budget`
* MCP tool search, so every MCP tool loads upfront, except where an organization's managed settings keep tool search on

The standard tool fields `name`, `description`, `input_schema` and `cache_control` are still sent.